`ubinary` and `binary`, two `output_dtype` settings on supported Voyage AI embedding models, apply the same rule per value: positive becomes 1, and zero or negative becomes 0.

| Value | Bit |
| --- | --- |
| -0.03955078 | 0 |
| 0.006214142 | 1 |
| -0.07446289 | 0 |
| -0.039001465 | 0 |
| 0.0046463013 | 1 |
| 0.00030612946 | 1 |
| -0.08496094 | 0 |
| 0.03994751 | 1 |

Packed in order, with the leftmost bit most significant, these give 01001101. `ubinary` returns that byte as 77, and `binary` returns it as -51.